Months ago, an online bookstore added its translation partner's organization ID under **Trusted organizations for sandboxes** in the Claude Console so that a catalog agent could keep using the partner's API key. The agent runs in a `limited` cloud sandbox on Claude Managed Agents, which is in beta. After the main migration, the partner's key is still there, and the developer assumes trust settles the matter.

Trusting an organization makes its keys work in the sandbox and keeps them out of the main removal step. It does not make them permanent. They get the same follow-up as keys from the session's organization (the one running the session): move their remaining Claude API calls out of the sandbox, then remove the keys. Calls made with a trusted organization's credentials follow that organization's data retention, encryption and region settings, and the agent's tool settings, approvals and budget don't cover them.